Group mappings in a Claude or Claude Console organization assign roles from Identity Provider (IdP) group membership under JIT or SCIM provisioning. When a user is provisioned with the wrong role, two links in that chain need checking. First, verify that the user is assigned to the correct group in the IdP. Second, verify that the group is mapped to the correct role in the Organization and access settings.